The Quality Control Checklist for Initiation Reports, from the initiating-coverage skill in Anthropic's anthropics/financial-services repository, sets how figures and tables are labelled. Each figure has a caption above it in the form "Figure X - [Company] [Descriptive Title]" and a line below it in the form "Source: [Specific sources with dates]". Figures are numbered in sequence (Figure 1, 2, 3...) with no gaps. Each table has a shaded header row and a source line at the bottom.